A junior analyst picked three similar companies, averaged their multiples and sent the result upstairs. It came back with two questions: why these three, and where did the numbers come from?

The comparables quality checks in Task 3 (Valuation Analysis) of the initiating-coverage skill, in Anthropic's anthropics/financial-services repository, address both objections. Comparables, or comps, value a company against peers. The checks call for 5-10 comparable companies, so three is too few. Peer selection has to be defensible, with documentation of why each peer was chosen. Any premium or discount to the peers needs justification with specific factors, and the data must be properly sourced with dates noted. One item is marked mandatory: a statistical summary showing the max, 75th percentile, median, 25th percentile and min. A lone average would not satisfy it.